**Using a Server Card to connect, or checking how it is hosted**

When an MCP server publishes a Server Card, its URL and headers do not have to be typed by hand, because the MCP Inspector CLI client fills them in when given `--server-card <url>`. A different job is confirming how the card is hosted, with no connection made. For that, the CLI takes a domain, an AI Catalog URL, or the card's own URL as the target of the method `server-card/check`.